**In the `/context` category rows I see kinds like `buffer` and `deferred`. What do they all mean, and do deferred tokens count as usage?**

The `kind` field on `SDKContextUsageCategory`, one row of the `/context` breakdown in the TypeScript Agent SDK, has four possible values:

- `used`: content occupying the context window.
- `free`: the part of the window that remains.
- `buffer`: the compaction reserve.
- `deferred`: tool schemas that Claude Code holds out of the window.

Deferred rows don't count. Claude Code excludes them from the usage calculation and lists them only for awareness, so don't add their tokens to what occupies the window.